Agents at a travel company complain that whenever they open a link from their booking tool in Claude to the company's itinerary site, a box asks them to confirm first. The tool's developer, Luis, would like links to that one site to open without the extra click.

That box is the external link confirmation modal. Whether Luis can let users skip it depends on how his MCP server reaches Claude. A directory connector, which Anthropic has reviewed and listed in its directory, can allowlist link destinations so that users skip the modal for them. A custom connector, added by a user or organization Owner entering the server URL, can't allowlist destinations.

The agency's Owner added the tool by URL, so Luis has no allowlist to configure. His route is to submit the server to Anthropic's directory and, once it is listed, allowlist the itinerary site as a destination.